**Multi-line prompts from a tmux pane**

Beatriz writes technical manuals and gives Claude Code long, multi-paragraph instructions. In plain Ghostty, Shift+Enter adds a line break. In a tmux pane it sends her message early, so she has been composing prompts in a notes app and pasting them in.

Inside tmux, Shift+Enter submits by default. To make it insert a newline in Claude Code, `~/.tmux.conf` needs these two lines:

```bash
set -s extended-keys on
set -as terminal-features 'xterm*:extkeys'
```

She runs `tmux source-file ~/.tmux.conf` to apply them to the running server. Three more steps follow: detach from tmux, attach again, and restart Claude Code.

Shift+Enter support also varies by terminal emulator. Ghostty handles it without setup, while it is not available in gnome-terminal. Pressing Ctrl+J, or typing `\` and then Enter, adds a line break in every terminal with no setup.